Mishti Sharma, Head of Product Marketing at the sales outreach platform Clay, said in Anthropic's case study, "Customers regularly mention that emails generated via Claude sound more human and natural as compared to those written by other LLMs." Clay customers also often reported that Claude performed best for crafting reliable, personalized email messaging. These remarks refer to Claude generally; the specific model the case study names as most embraced by Clay users is Claude 3 Haiku.